**Q: We got a no-expiry grant on our MCP webhook, so I deleted all the periodic calls. Fine?**

It will work, but SEP-3415, the MCP Events Extension proposal created 2026-10-05, says clients SHOULD still make two calls occasionally, even with `refreshBefore: null`.

Calling `events/subscribe` again does three things. Its response advances your cursor (the saved resume position) during quiet periods, it surfaces delivery problems in `deliveryStatus`, and it reactivates delivery that was suspended. Calling `events/list`, which lists the server's event types, bounds how long a descriptor change can go unnoticed by a client with no live connection.

What the no-expiry grant changes is that correctness no longer depends on these calls. The subscription doesn't lapse for lack of a refresh, though the server may still drop it after sustained delivery failure.